Deployment, databases, analytics and delivery for apps built with Replit's Claude-powered agent come from Google Cloud: Cloud Run for instant deployment, Cloud SQL for automatically provisioned databases, BigQuery for analytics and Google's CDN for global delivery. Together these form the Agent Platform stack behind every Replit Agent 4 session. Anthropic's case study adds that the security infrastructure of that platform is what allows the agent to work with enterprise customers' sensitive codebases and credentials.